**Our team cares about more than tidy formatting. I assumed the review piece in Superpowers only checks coding style. Is that all it looks at?**

It looks at more than that. The Superpowers plugin for Claude Code includes a code-reviewer agent, and that agent evaluates implementations against three things: plans, coding standards and architectural principles. Coding standards are one of the three measures, but the agent also compares the implementation with the plan it was meant to follow and weighs it against architectural principles. Code review appears in the plugin's list of skills too, which includes subagent-driven development with built-in code review.